**How a tool-loop turn uses tokens when Claude thinks**

Thinking on Claude Platform lets Claude reason through a problem before it answers, and the developer chooses how much of that reasoning to see. Combined with tools in the Claude API, thinking takes place inside a tool loop: Claude asks for a tool, the application runs it and returns a `tool_result`, and Claude continues. The whole loop counts as one assistant turn, however many requests it takes, and the turn ends only when Claude gives its full response.

Two consequences follow for anyone estimating the size of an agent's work.

The first concerns limits. The `max_tokens` parameter is applied to one request at a time. A turn with one tool call and a final answer takes two requests, and each of them is held to `max_tokens` separately. A longer loop has more requests, each with its own limit, so the parameter places no bound on the turn as a whole.

The second concerns the context. Reasoning that Claude produced in an earlier request of the current turn remains in the context for the later requests of that turn. This holds on every model. Because it remains there, the earlier thinking is billed as input when those later requests run.

Not every request adds new thinking. With adaptive thinking, Claude determines the need again for each request. The first request after user input typically holds most of the reasoning, and a request that only processes tool results can skip thinking at any effort level, including `xhigh` and `max`. Whatever thinking the turn has already produced still travels forward with it.